**`/chrome` → "Select browser…"**

"Select browser…" is an entry under Claude Code's `/chrome` command that let Claude in Chrome users pick which connected browser to use. It came with Claude Code 2.1.154, released May 28, 2026. The release added a second route as well: the choice could be made in-chat when a browser action ran while multiple browsers were connected.